`disableNonessentialServices` controls a group of service connections in Claude Desktop on third-party (3P). While it is `false`, the perimeter firewall must allow `www.google.com` and `*.gstatic.com` for connector and site icons, and `www.claudeusercontent.com` for the artifact preview iframe. Artifact previews also load assets from three CDNs: `cdnjs.cloudflare.com`, `fonts.googleapis.com`, and `cdn.jsdelivr.net`. Linux devices need two more entries for the spellcheck dictionary download, `redirector.gvt1.com` and its redirect targets `*.gvt1.com`. The same setting covers the MCP App widget hosts.